**Where does the Notion secret get added to Claude Tag's requests?**

*Experienced admin here. After I paste the Notion integration secret into Claude Tag, how does it get onto the API calls? I'm picturing it being applied from inside Claude's sandbox.*

It's applied outside the sandbox. For the Claude Tag Notion connector, a component called the Agent Proxy injects the credential at the network boundary. The credential in question is the internal integration secret from Notion, which you enter in the "Claude's integration secret" field when adding the connector. It's Claude's own credential, not a person's, and the connector uses it to call Notion's HTTP API, with `api.notion.com` preset as the allowed website.